At a county agency, an observability engineer sees telemetry arriving from Claude Desktop but nothing from colleagues who use Claude for Microsoft 365. Both products use the same **Telemetry endpoint**, the Claude for Government setting that holds the base address of the agency's OpenTelemetry collector, so she checks what differs. Claude for Microsoft 365 has one extra requirement: the collector must also accept cross-origin requests from the agency's Claude for Government host. If the collector does not allow that origin, she needs to configure it to do so.

To check whose activity is coming through, she can look at the records themselves. Each telemetry record that Claude for Government products send to the agency's collector identifies the member, so she can tell which person a given record belongs to.